A person with a folder of documents on their computer may want Claude to read them and save its results back to disk without uploading inputs or downloading outputs by hand. On desktop, Claude Cowork does this through its direct local file access. Since the Cowork session itself runs on Anthropic's servers, the Claude Desktop app for macOS or Windows has to stay open and connected for Claude to reach those files.